The `MR !N` badge is Claude Code's clickable footer indicator for a branch with an open GitLab merge request, available in v2.1.234 or later with an authenticated `glab` CLI. Its underline is green when GitLab reports the merge request as mergeable, yellow for any other open state, and gray for a draft. It refreshes as soon as a `git push`, or a `glab mr` command that changes the merge request such as `glab mr create` or `glab mr merge`, succeeds in the session. Merging or closing removes it.